A sign-in connection is owned by the individual user rather than by an organization, for sign-ins that request only sign-in scopes in the Sign in with Claude beta on Claude Platform. The connection is the record of a lasting link between an OAuth app and that person's Claude account. It also has a per-app limit: a user can hold no more than one sign-in connection with any given app.